Claude, and the people using a Claude connector, need to know whether a given tool merely reads data or is able to modify or delete it. They learn this from hints that the tool declares. In the Model Context Protocol (MCP), the read-only case is covered by the `readOnlyHint` annotation and the modify-or-delete case by `destructiveHint`. Declaring the pair is required for every MCP tool.